**Telling a dead stream from a thinking model**

*During long reasoning on Claude Opus 5.6 no text shows up. Should I just disable my idle timeout?*

There's no need, because the stream isn't silent. While Claude Opus 5.6 thinks, the API sends a `thinking_delta` event with empty content about once a second. Those events show that the connection is alive even though they give you nothing to display.

Trouble comes when a client filters out empty events before the timer sees them, or counts only visible text as activity. Reset the idle timer on any event the stream delivers, empty or not, and the timeout won't fire during normal thinking.